Microsoft 365 is read-only by default for the Claude for Manufacturing plugin, yet two of its pages still refresh at a fixed address from run to run. That is possible because they are stored in the user's Claude artifact store, which belongs to the user's own Claude account and is not M365 or a system of record. Published on the first run and then updated at one unchanging URL as `live-dashboard.md` describes, these Operations and Quality command-center pages are called live dashboards.